# Code Review: Hook Input Handling in a TypeScript Agent SDK App

The pull request adds helpers for hooks, the callbacks that the TypeScript Agent SDK runs at named events. `parseOutput` is the team's existing function for the structured `Output` object from `PostToolUse`.

```typescript
function onBatch(input: PostToolBatchHookInput) {
  return parseOutput(input.tool_calls[0].tool_response);
}

function taskLabel(task: BackgroundTaskSummary) {
  return task.name!.toUpperCase();
}

function onFailure(input: StopFailureHookInput) {
  return input.error_details!.trim();
}
```

**`onBatch` reads only the first call.** `PostToolBatch` does not fire per tool. It fires once, after all calls in a batch have resolved and ahead of the next model request. Loop over `tool_calls`, where each `PostToolBatchToolCall` has `tool_name`, `tool_input` and `tool_use_id`.

**`onBatch` uses the wrong parser.** In a batch entry, `tool_response` is the serialized `tool_result` content. That shape differs from the structured `Output` object in `PostToolUseHookInput`. Both fields are typed `unknown`, so the types give no warning. The batch field is also optional and needs an `undefined` check.

**`taskLabel` asserts an optional field.** A `BackgroundTaskSummary`, which `Stop` and `SubagentStop` hooks receive, guarantees `id`, `type`, `status` and `description`. The fields `command`, `agent_type`, `server`, `tool` and `name` may be missing. Write `task.name ?? task.description`. A matching label for `SessionCronSummary`, passed to the same hooks, needs no such guard, because `id`, `schedule`, `recurring` (a boolean) and `prompt` are all required.

**`onFailure` ignores the guaranteed field.** On `StopFailureHookInput`, `error` is required and has the type `SDKAssistantMessageError`. The strings `error_details` and `last_assistant_message` are optional. Report `error` first and append the details only when they exist.